To cut waiting in an agent that reconciles warehouse inventory counts, a developer drew up a shortlist containing only Claude models smaller than the one in production. The shortlist is half complete. When picking a model on the Claude API for latency, candidates should come from the current model lineup on both sides of the present choice. A smaller model usually has a shorter time to first token (TTFT, the wait before the first token arrives) and a higher output speed. A more capable model, however, sometimes finishes in fewer turns, which matters in an agent where every turn is another call. The developer should add at least one larger candidate and run them all on the same eval. Whatever a larger model adds per task counts against the application's cost limit.